**One error handler for every tool type: possible?**

*I'm writing a single function to report tool failures in my Claude API app. It has custom tools plus web search. Can the same code path cover both?*

No, because the two tool types report errors in different ways. A client tool is one that your own code runs, so you report its failure yourself: send a `tool_result` block with `is_error` set to `true` in the next `user` message. A server tool, such as web search, is one that Claude runs internally. You don't send an `is_error` result for it. The Claude API places the error inside that server tool's own result block. Have your reporting function handle client tools only, and read the returned result block when you want to see a server tool's error.